**Questions about the plan-payroll skill**

The plan-payroll skill is in the Small Business plugin of Anthropic's anthropics/knowledge-work-plugins repository. It checks whether cash covers payroll, drafts reminders to close a gap and prepares the run for the owner to submit.

*Which connector failure stops the chain?*
An unreachable ledger does. When none of MYOB, NetSuite, QuickBooks, Xero or Zoho Books can be reached, the skill tells Claude to stop and name the missing category, since the whole chain rests on the forecast. A failed payment connector or mail connector (Gmail or M365) is named, and the work goes on without it.

*Can the chain use a tool that it does not list?*
Yes. The listed connectors are the tested paths and not a limit. Claude is told to offer `build-connector`, which looks in the connector directory first and otherwise goes through Zapier, never hand-building against a raw API. After connection, the tool is an optional connector like the others and is subject to the same approval gates.

*Can payroll flags be approved all at once?*
No. Batching the anomaly review is ruled out, and each issue for each person gets its own decision.

*Does money expected from reminders count as cash in hand?*
It does not. The skill tells Claude to label such amounts as projected and not to promise them as though they had landed.

*What is offered when the chain ends?*
The natural next step is `/pay-the-bills`, which handles vendors with the same cash picture on screen. The skill also names `cash-flow-snapshot` for tracking the position as reminders convert and `/close-month` for the end of the period. Claude may offer three at most and skips anything the owner declined earlier in the session.